When a product listing needs a photo it does not yet have, the listing copy must not read as if the picture were already there. What gets written is a text description of the shot to add and of what that shot should show. The merchant agent's catalog-listings skill, in Anthropic's anthropics/commerce-agents repository, calls this description an image callout and instructs Claude to write it that way.